Limiting a Claude Tag connection to certain HTTP methods and paths is done from the access bundle that carries it: open the bundle, find the connection in its list of connectors, and use `Edit`. Getting the connection into the bundle in the first place takes one of two routes. Pick a service when adding it, or, for any system with an API that Claude should reach while working in Slack, choose `Custom connector`.